**Q: My salon needs appointments online. As I understand it, the booking feature of WeInc's Claude connector handles the scheduling but doesn't charge customers. Have I got that right?**

That's correct: no payment is taken through the booking section. The WeInc connector lets you add an online booking section to your website from a Claude chat, and that section carries your services and your opening hours. When someone books, you as the owner are emailed about it, and this happens for each booking. The visitor who booked gets a confirmation and a reminder.